The project role requirement for a customer-owned Google Cloud Storage bucket under Enterprise Frontier Safeguards (EFS, beta) can be met in either of two ways. One is Project Owner. The other is the complete set of these four roles on the Google Cloud project:

* `roles/storage.admin`
* `roles/cloudkms.admin`
* `roles/iam.roleAdmin`
* `roles/serviceusage.serviceUsageAdmin`

A person who isn't Project Owner needs every role in the list.